**Incident write-up: the summary that never arrived (Claude Opus 5.6, compaction beta)**

*What happened.* A support assistant built on the Claude API and Claude Opus 5.6 used compaction, the beta feature in which the model writes a summary of a long conversation. Compaction was set to trigger at a token threshold, and every request carried `max_tokens` of 4,096. In the longest conversations the summary was sometimes truncated and sometimes absent. The logs showed no failed request.

*Why nothing alerted.* With threshold-triggered compaction, a limit that is too low can cut the summary off or drop it without returning any error. An alert that watches only for errors sees nothing.

*Why 4,096 was too low.* Claude Opus 5.6 wrote longer summaries than Claude Opus 5.5 in Anthropic's testing, and at 4,096 it often returned none for a long conversation. The floor is 16,000.

*Fix.* The team raised the limit on every request that turns compaction on. The field is `max_tokens` in the API, `maxTokens` in the Java and PHP SDKs, and `MaxTokens` in C# and Go. The changed JSON field:

```json
{"max_tokens": 16000}
```

*Follow-up for the high-effort route.* One route runs at `xhigh` effort, the setting that controls how much the model thinks. At `xhigh` or `max`, compaction needs at least 64,000 and a streamed response, so that route now streams and sends these fields:

```json
{"max_tokens": 64000, "output_config": {"effort": "xhigh"}}
```

*Follow-up for the on-demand route.* A separate feature compacts only when the application asks. There the higher limit goes on the request that asks for the summary, and the code needs a path for a response that contains no summary. That path was added.